SDK beta is the milestone in SEP-3398's Model Context Protocol (MCP) release cycle at which Tier 1 SDK betas are published for ecosystem testing. Tier 1 is a level in the MCP SDK tiering policy. The milestone falls 1.5 months before a specification release. SEP-3398, accepted on 2026-10-14, also sets when SDK work on a proposal starts: implementation begins after the proposal has been accepted.